`SendMessage` became the way to continue a previously spawned agent in Claude Code 2.1.77, when the Agent tool stopped accepting a `resume` parameter. The call takes the agent's ID:

```
SendMessage({to: agentId})
```

From that release, `SendMessage` also auto-resumes stopped agents in the background instead of returning an error.